**How settled is the API, and who sets the header?**

Oren leads a small team building a recipe assistant that should remember each cook's tastes. Before committing, he asks two questions: how stable is the interface for saved notes, and does the team need to attach a special header to every request?

The feature is memory stores in Claude Managed Agents, containers of text files that persist between sessions. As of the Claude Cookbook guide "Build agents that remember your users" (April 24, 2026), memory stores were part of the Claude Managed Agents public beta, and the API may change before general availability.

The beta requires an `anthropic-beta` header. The Anthropic Python SDK adds it automatically for every method under `client.beta`, so this call needs no header code:

```python
from anthropic import Anthropic

client = Anthropic()
store = client.beta.memory_stores.create(
    name="Cook Preferences",
    description="One cook's favorite cuisines and disliked ingredients.",
)
```